Numbered, MLA, APA and Chicago are the four citation formats that a Claude Code user can choose among when producing a research report with one of the plugins in the Claude marketplace. The reports come from AI-powered research that brings multiple sources together and cites them. The plugin that provides this research skill, with its configurable citation style, is Tavily.